If a Conditional Access policy blocks device-code sign-in, or the Entra ID app registration has "Allow public client flows" disabled, Foundry users of Claude Desktop on 3P can still sign in through the system browser, since neither condition stops that flow. The app registration needs `http://127.0.0.1/callback` added under "Mobile and desktop applications". The flow itself is chosen by setting the managed-configuration key `inferenceFoundryAuthFlow` to `browser`.